After a failed Claude API response, the Anthropic PHP SDK has two questions to answer: try again or not, and after what delay. The delay comes from a short exponential backoff unless the response names a wait, which it does in `retry-after`. The first question is normally answered by the status code, but a response can overrule its own status with a `true` or `false` value. The header that carries this overruling value is `x-should-retry`.